Last Tuesday's rewrite of the instructions for a wedding-seating planner looked marginally better on the eval, and Thursday's looked marginally worse. Neither gap was larger than the wobble the developer sees when she reruns the same prompt on the Claude API. She has a third idea drafted.

The stopping rule for prompt rounds in an eval-driven Claude cost-reduction search has already fired. Prompt rounds end when two consecutive variants fail to beat the incumbent beyond the noise band. The incumbent is the best configuration so far, and the noise band is the range of ordinary run-to-run variation, so Tuesday's small edge does not count as a win. She keeps the incumbent prompt and shelves the third draft. The rule fits the usual shape of results, in which wins arrive in rounds 1-2 and rounds are capped at roughly 3-4 per model.